One archive action on Claude Platform can leave every member of an organization unable to sign in to Claude Code through Console billing. An admin tidying up unused workspaces might notice one that nobody remembers creating, because Anthropic added it automatically the first time a member used a Claude Console account to sign in to Claude Code. That entry is the Claude Code workspace, and it should be left unarchived while the organization relies on this sign-in path.